A robotics lab wants its log-analysis agent to execute commands on the lab's own workstations. The graduate student in charge asks what pieces must exist that didn't while Anthropic ran the containers.

Switching Claude Managed Agents (beta) from a cloud environment to a self-hosted sandbox adds three things:

1. A `self_hosted` environment, whose ID new sessions and deployments reference.
2. An environment key, generated in the Claude Console, which the worker authenticates with.
3. A worker, the program the lab runs to carry out the agent's bash and file tool calls and send each result back.

The second item has an exception. On Claude Platform on AWS and Claude Models on Google Cloud (Anthropic managed), the worker doesn't use an environment key and relies on the platform's credentials. A lab on the Claude API needs all three.